**Q: I've run security scanners in CI for years and usually want them on every push. I gather claude-code-security-review can do that, but at the cost of a noisier review. Is that accurate?**

Yes, according to the README of that GitHub Action. The optional input `run-every-commit` runs Claude Code on every commit and skips the cache check. It defaults to `false`, so you have to enable it:

```yaml
      - uses: anthropics/claude-code-security-review@main
        with:
          claude-api-key: ${{ secrets.CLAUDE_API_KEY }}
          run-every-commit: true
```

The README attaches a warning to this input: "May increase false positives on PRs with many commits." The added noise is stated as a possibility, and the warning concerns pull requests that contain many commits.